**What leaves the screen when Claude operates a computer**

Screenshots of the display, the user's Inputs (what is sent to Claude), and the Outputs (what Claude produces) are the data processed and collected when a user prompts Claude to work on a computer. Beyond these, Anthropic will gather nothing further from the user's computer interface. This describes computer use, a beta feature that developers build and enable on the Anthropic API for Anthropic's commercial customers.